**Who picks where outputs get written in the product-legal plugin, and who judges whether looking across matters is okay? Is that the matter-workspace skill?**

Neither decision belongs to it. In Anthropic's claude-for-legal product-legal plugin, the matter-workspace skill does not auto-route outputs. The substantive skill, the one doing the legal work, decides where to write. Matter-workspace tells that skill which folder is active, not what to put in it. It also does not decide whether cross-matter access is appropriate. That access is governed by the `Cross-matter context:` flag in the practice-level CLAUDE.md, and the skill describes its own role in a single line: "It reads the flag and obeys."